**Where file contents and file details live on a self-hosted Managed Agents server**

Looking up a file in the database of a self-hosted Claude Managed Agents server yields its name, size, and owner. To reach what is inside the file, go to the bucket or directory that the server uses for contents. That location is called the file store, and the server keeps contents there if you have turned on the Files API.